**We've been happy with `mcp_servers` for tool calls, but product now wants Claude to use the prompt templates and documents that our MCP server exposes. Is there a flag to switch those on?**

That requirement points you to a different approach. The `mcp_servers` API parameter of the MCP connector (beta) is the choice when a remote Model Context Protocol (MCP) server is reachable by URL and you only need tool support. For MCP prompts or MCP resources, use the Anthropic SDK's client-side MCP helpers.

With the helpers, your code holds the MCP client connection, fetches the prompt or resource, and converts it to a Claude API type. In Python, `mcp_message(message)` converts a prompt message and `mcp_resource_to_content(resource)` produces a content block. The helpers are also the route when you want more control over the connection with the base SDK.